**Q: I'd like to speak to Claude in a language other than English instead of typing. Did Anthropic ever add that?**

Yes. On December 17, 2026, Anthropic announced in the Claude changelog that voice mode and dictation had started working in more languages. The entry, titled "More voice and dictation languages," was labeled a beta and applied to all plans. The two features cover different ways of using your voice: voice mode lets you talk with Claude, and dictation lets you speak your prompts. Anthropic's stated purpose for the change was to let people do both in more of the languages they use. At the time of that announcement, support for languages other than English was still in beta.